**The access token of a billing connection**

The `access_token` of a `billing:attribution` connection in Claude Platform OAuth (beta) authenticates as the app's operator service account. It runs in the app's default workspace, which the API calls the `connection_token_workspace_id` setting. Requests that use it on `/v1/messages` and `/v1/chat/completions` are billed to that connection's customer. The token is accepted only on a documented list of endpoints, and every endpoint outside that list refuses it.